Anonymous, null or "none" authentication gets specific treatment in the Early Reachability Audit of the Claude Security plugin for Claude Code. These are mechanisms that can be satisfied without a secret, and the audit rules that they do not cross the authentication boundary, the point where a peer's identity is established. As a result, code protected only by such a mechanism is classified as pre-authentication code.